# Support reply: "We set a $20 budget, and four runs spent more than $20"

Thanks for sending the settings of your weekly scheduled deployment in Claude Managed Agents (beta, header `managed-agents-2026-04-01`). Your deployment carries this budget:

```json
{"type": "limit", "max_list_cost": {"amount": "2000", "currency": "USD"}}
```

You read the amount correctly: it is in cents, so `"2000"` is $20. The scope of the cap is narrower than you expected, though. Whenever the schedule starts a session, the deployment copies the cap onto that session. Nothing adds the runs together, so each of your four runs was free to spend up to about $20 USD. A session pauses with `budget_reached` only when its own list cost reaches the cap.

**Can you lower it now?** Yes. The `budget` object (`Budget` in C# and Go) is accepted on update as well as on create. The new value governs runs that start afterward. The session that is working right now keeps the cap it began with, and you can change that cap through the session itself. The `async_tools` setting follows the same timing, in case you edit both.

**Can you drop it for a while?** Send `"budget": null`. Your colleagues use several SDKs, so here are the spellings:

| Client | Removal syntax |
|---|---|
| Python | `budget=None` |
| TypeScript | `budget: null` |
| Ruby | `budget: nil` |
| C# | `Budget = null` |
| Java | `.budget(Optional.empty())` |
| Go | `Budget: param.NullStruct[anthropic.BetaManagedAgentsBudgetLimitParam]()` |
| PHP | `requestOptions: ['extraBodyParams' => ['budget' => null]]` |
| Rust | `.budget(Nullable::Null)` |
| CLI | `--budget null` |

Removal is reversible for a deployment: you can set a budget on it again later, which a session does not allow.